**Four signs that a Claude prompt needs more structure**

Twenty pages of sales records is a large amount of data. Buggy code alongside its documentation is a mix of distinct content types. Text inserted into a template from a variable may be mistaken for the author's instructions. And sometimes the author simply wants it obvious where one part of the prompt ends and the next begins. These four conditions are where XML tags help Claude most: wrapping each block in a descriptive pair such as `<docs>` and `</docs>` marks it off from the rest of the prompt.